A plugin hosted on github.com can have its marketplace pin follow published releases: the pin moves to the commit behind the `releases/latest` tag, ignoring drafts and prereleases and dereferencing annotated tags. If the plugin lives in a subdirectory given by `path:`, the whole repository's latest release is what counts. Plugins on GitLab or Bitbucket cannot use this mode, since flagging one produces a warning and a skip, leaving its pin stuck. The mode is `releases-only`, set through `tracking-config` in the `bump-plugin-shas` action of anthropics/claude-plugins-community.